# Personal Data in Claude's Training Material

Large language models such as Claude are trained on content including text, images and multimedia, so that they learn the patterns and connections between words and content. This passage follows Anthropic's explanation for its consumer products (Claude Free, Pro and Max, including Claude Code used from accounts on those plans).

**Where personal data can enter.** Anthropic names four sources of training data that may contain it:

1. Information publicly available on the Internet.
2. Datasets obtained under commercial agreements with third-party businesses.
3. Data provided by users or crowd workers.
4. Data that users allow Anthropic to use to improve Claude, such as chats and coding sessions.

**Why it is there.** Anthropic does not actively set out to train on personal data. A large amount of what is on the Internet relates to people, so personal data may be included incidentally. Its only use in training is to help the models learn about language and how to understand and respond to it.

**What it is not used for.** Four uses are ruled out: contacting people, building profiles about them, trying to sell or market anything to them, and selling the information itself to a third party. The same commitment covers chats and coding sessions that consumer users allow Anthropic to use.

**What training leaves behind.** According to Anthropic, a trained model does not store text the way a database does, and it does not simply "mash-up" or "collage" existing content. It identifies general patterns in text in order to help people create new content. Once training is finished, the model has no access to the original training data and does not pull from it.